An engineering manager who wants Claude Code use reported by a script has several Claude administration APIs to choose among. The Admin API manages things like members, the Compliance API reads activity records, and the Usage and Cost Analytics API reports tokens and cost. Claude Code use is covered by the Analytics APIs. The script obtains its management credential, an Admin API key or token, and then calls them.